**Meeting more patterns and frameworks through variety**

Exposure to a range of patterns and frameworks improves what a learner takes away from case interview practice, and that range comes from working more than one kind of case. Pricing, growth strategy, market entry and profitability are among the kinds available. A learner gets this variety by using Claude to generate cases of each type.